**`@cloudflare/workers-oauth-provider`**

`@cloudflare/workers-oauth-provider` is a package shipped by Cloudflare. Anthropic's `build-mcp-server` skill describes it as a drop-in that handles the authorization server side of OAuth: CIMD/DCR endpoints (two auth flows), token issuance and the consent UI. It wraps an `McpAgent`, Cloudflare's wrapper for MCP (Model Context Protocol) servers on Workers, and gates `/mcp` behind a token check. The Cloudflare template `cloudflare/ai/demos/remote-mcp-github-oauth` shows the wiring, and the skill's `auth.md` covers the protocol details.